A backend developer at a print shop wants a Go process on the shop's own server to ask whether an agent environment has a job waiting, and then confirm receipt of it. He has been planning his own database table of jobs for this.

The Anthropic Go SDK has beta methods for both steps under `client.Beta.Environments.Work`, the group for an environment's self-hosted work. `Poll` sends GET /v1/environments/{environment_id}/work/poll, and `Ack` (acknowledge) sends POST /v1/environments/{environment_id}/work/{work_id}/ack.

```go
// pollParams is an anthropic.BetaEnvironmentWorkPollParams
work, err := client.Beta.Environments.Work.Poll(ctx, environmentID, pollParams)

// ackParams is an anthropic.BetaEnvironmentWorkAckParams
acked, err := client.Beta.Environments.Work.Ack(ctx, workID, ackParams)
```

The string argument changes between the two calls: `Poll` expects the environment's ID, and `Ack` expects the work item's ID. Both return `*anthropic.BetaSelfHostedWork`.